**Checking a model list for cheaper refusal retries**

A meal-kit company routes support chats to different Claude models by plan tier. Before adding code that retries refusals elsewhere without re-paying for the cached order history, the developer needs to know which tiers qualify.

That saving comes from fallback credit, a beta on the Messages API that is enabled by `fallback-credit-2026-07-01` on both requests. Ten models are listed as supported:

- Opus: `claude-opus-5-6`, `claude-opus-5-5`, `claude-opus-5`
- Sonnet: `claude-sonnet-5-6`, `claude-sonnet-5-5`
- Fable: `claude-fable-5-2`, `claude-fable-5-1`, `claude-fable-5`
- Mythos: `claude-mythos-5-2`, `claude-mythos-5-1`

Compare each tier's exact model ID with these names. A match isn't the only condition: the retry must be the same request, sent to a permitted fallback model within 5 minutes with the token from `stop_details`. Even then, some refusals return no token.